**Where is the request id?**

*I want the request id of each Claude API call in my logs. In C# I've been logging `message.ID`. Is that where the SDK puts it?*

The Claude C# SDK puts the request id on `RequestID`, a property of the raw HTTP response. You get that response by calling through `client.WithRawResponse`:

```csharp
using var response = await client.WithRawResponse.Messages.Create(new MessageCreateParams
{
    Model = "claude-opus-5-6",
    MaxTokens = 1024,
    Messages = [new UserMessageParam { Content = "Hello" }],
});

Console.WriteLine(response.RequestID);

Message message = await response.Deserialize();
Console.WriteLine(message.ID);
```

Log `response.RequestID` for the request id. `message.ID` is read from the deserialized `Message`, which remains available from the same call through `Deserialize()`.